**Group installation settings for plugins**

A group installation setting assigns access to an organization-owned Claude Enterprise plugin for one role-based access control group. Each plugin can hold one such setting per group, managed through the Plugins API. A member in several groups that hold settings receives the most permissive one, ranked `required`, `auto_install`, `available`, `not_available`. Anyone outside all groups holding a setting receives the organization-wide value. When a group is deleted, its settings disappear from every plugin.